**Load as a cause of `proxy unavailable`**

The error `proxy unavailable: the Anthropic API could not be reached` can come from load on Claude Code's self-hosted Agent Proxy. Anthropic can refuse the proxy's calls when sessions behind your proxies send an unusually high number of requests. A session stuck in a loop is one example of what produces that volume. The fix is to stop that session.